**Code review: options for a changelog agent (Python Agent SDK)**

The submitted code:

```python
from claude_agent_sdk import ClaudeAgentOptions

options = ClaudeAgentOptions(
    system_prompt="You write changelogs.",  # TODO: rebuild on every request
    output_format={"schema": {"type": "object"}},
    env={
        "API_TIMEOUT_MS": "60000",  # stop any response after one minute
        "CLAUDE_CODE_MAX_RETRIES": "40",
    },
)
```

**`output_format` is incomplete.** Structured output validation expects a `dict` with both `type` and `schema`. Add `"type": "json_schema"`, the required value for JSON Schema validation, next to the schema.

**The timeout comment is wrong.** `API_TIMEOUT_MS` limits only the wait for response headers on each request attempt. A response that has begun streaming can run past one minute. Note as well that lowering it from the default `600000` affects all subagents along with the main loop.

**Forty retries will not happen here.** `CLAUDE_CODE_MAX_RETRIES` defaults to `10` and is capped at `15`; the cap is lifted only when `CLAUDE_CODE_RETRY_WATCHDOG` is set on Claude Code v2.1.199 or later. Each retry receives its own `API_TIMEOUT_MS` window.

**The TODO calls for the object form.** `SystemPromptCustom` is equivalent to a string prompt but can also carry `snapshot`. With `snapshot` set to `False`, the system prompt is rebuilt on every request; otherwise the session reuses the prompt it recorded on its first request. Both the type and the field need `claude-agent-sdk` v0.2.153 or later. The `prompt` text goes to the CLI as a command-line argument, so command-line length limits still apply.

```python
options = ClaudeAgentOptions(
    system_prompt={
        "type": "custom",
        "prompt": "You write changelogs.",
        "snapshot": False,
    },
    output_format={"type": "json_schema", "schema": {"type": "object"}},
    env={"API_TIMEOUT_MS": "60000", "CLAUDE_CODE_MAX_RETRIES": "15"},
)
```